The Shoptet Sales & CRO Skills - Automations.app plugin, a set of ten Shoptet skills in the Claude marketplace, mentions one outside add-on in its listing: Poptin's. The listing describes that add-on as optional for relevant signup workflows. Opt-in capture is one of the areas the plugin's skills cover, alongside topics such as lifecycle email and conversion testing, and by the listing's account Poptin's add-on is not a requirement for the signup work it relates to.